To divide Claude API spend by tokens, each cost row has to be paired with the right count. In the Usage and Cost Analytics API, rows from `/v1/organizations/analytics/usage` hold counts in fields such as `uncached_input_tokens`, `cache_read_input_tokens` and `output_tokens`. Cost rows can be labeled with the matching usage field names by grouping `GET /v1/organizations/analytics/cost` with `group_by[]=token_type`. The value in a grouped row names the usage field to use as the divisor for that row's amount.